**I've worked in maintenance for years. How does IFS Nexus Black's Resolve actually spot trouble before equipment breaks?**

Resolve, the AI assistant that IFS Nexus Black built on Claude, draws on Claude's multimodal capabilities. Anthropic's customer story names three things that Resolve does with them. It analyzes thousands of equipment images, it correlates sensor readings, and it connects patterns across visual inspections and operational data. The purpose is to spot what humans might miss and to catch problems before they become failures. The story says that Claude's capabilities opened up approaches for IFS Nexus Black that weren't possible before.